**Q: If an MCP extension's stage is just a folder, couldn't anyone with commit rights promote it by moving files?**

The process guards against that. SEP-3392, the Model Context Protocol's Extension Lifecycle proposal created 2026-09-25, notes that moving a directory takes only write access to the repository, while renaming a repository takes administrator access. Because the move is the easier action, the SEP requires a Core Maintainer to approve it.

The work is split between two roles. The Extension Maintainers of an `ext-` repository move the specification into its stage directory, and a Core Maintainer approves the move. An extension enters `specification/beta/` or `specification/stable/` only through a pull request with that approval, so it cannot display a stage that no SEP has granted.